A student experimenting with the trip-planning demo thinks the reviewer's instructions need rewording, and he also wants a clean way to remove everything when the semester ends. Anthropic's road trip planner quickstart for Claude Managed Agents covers both with scripts.

To change either agent's model, prompt or tools, he edits its file, `agents/roadtrip-planner.md` for the planner or `agents/plan-reviewer.md` for the reviewer, and re-runs setup:

```bash
./agents/setup.sh
```

The script runs `ant apply`, which publishes a new version of the agent, and new trips pick that version up. For cleanup, he runs:

```bash
./agents/teardown.sh
```

Teardown archives everything and removes `claude-lock.json`, the file where `ant apply` recorded the resource IDs that the app reads.